# Exercises: finding the answer in a Claude Sonnet 5.5 reply

These exercises assume a Claude API integration that can't use structured outputs (schema-matching JSON responses) and asks Claude Sonnet 5.5 for JSON in the prompt. The task is ranking three suppliers, and the reply text is:

```text
First pass: {"ranking": ["A", "C", "B"]}
B's delivery score is higher than C's, so they swap.
{"ranking": ["A", "B", "C"]}
```

**1. Why does parsing the whole text as JSON fail?**
Claude Sonnet 5.5 often works the problem out in the response text and places the JSON at the end. That JSON usually holds the right answer, but the prose around it breaks a whole-response parser.

**2. What does slicing from the first `{` to the last `}` return?**
It returns the draft, the sentence and the final object together. The model occasionally writes such a draft, so this slice is unsafe.

**3. Which value does the recommended scan keep?**
The scan attempts a parse at each `{` or `[`, resumes from the end of any value that parses, and keeps the last one. It finds two objects and keeps `{"ranking": ["A", "B", "C"]}`. Resuming from the end stops the inner arrays from being counted separately.

**4. Which blocks supply the text?**
Only `text` blocks do. The first block may be a `thinking` block: with adaptive thinking its `thinking` field is empty under the default `display: "omitted"`, and with `between_tools` thinking it can be a progress update.

**5. When is the result rejected?**
A `stop_reason` of `"max_tokens"` marks the response as failed. Missing fields call for one retry.

**6. What changes for one record per line?**
Keep the last run of values that only spaces, commas or line breaks separate.